A developer adapting Claude's lesson-planning instructions for a school network wants to shorten each run. He asks whether Claude could skip the subject-specific file and draft straight from the main instructions.

Anthropic's `k12-lesson-plan-creation` skill rules that out. It states, "Loading the matching reference file is mandatory," and it calls drafting a lesson without first reading that file a critical failure. The reason is what the file contains. A subject reference such as `references/math.md` carries the complete subject-specific instructions: clarify priorities (which questions to ask the teacher first), curriculum branching, grade-band structures, section structure, non-negotiables, and what goes on each page. The main SKILL.md routes to the right file, and Claude is told to treat the loaded reference as its full skill instructions for that turn.